**The `content` array of a cited one-line-per-field Claude response**

The `content` array in a Claude API response holds the answer as a sequence of text blocks. When a prompt asks for one cited line per field, the array can alternate blocks without citations and blocks with them, as in this shortened example:

```text
{"type": "text", "text": "grass_color: "}
{"type": "text", "text": "green", "citations": [...]}
{"type": "text", "text": "\nsky_color: "}
```

Here the label is uncited and the value is cited. That split is not the only possibility, because a cited block can also hold a whole line. Parsing code has to accept both layouts.